**Three pairs of Zoom Auto Dialer endpoints compared**

Some related operations in the Zoom Auto Dialer API have paths that cannot be derived from each other. The pairs below come from the Auto Dialer reference in the Zoom plugin for Claude, and the names in parentheses are operation IDs, the identifiers assigned to each method and path.

**Call history: singular against plural.** Get Call History is `GET /dialer/call-history` (`GetCallHistory`). Get Call History by ID is `GET /dialer/call-histories/{callHistoryId}` (`GetCallDetailsbyCallID`). The first path says `call-history`, while the by-ID path says `call-histories`.

**Batch work: suffix against no suffix.** Prospects are the entries in a call list. Creating them in batch uses a dedicated path, `POST /dialer/call-lists/{callListId}/prospects/batch` (`CreateProspects`). Updating them in batch uses `PATCH /dialer/call-lists/{callListId}/prospects` (`UpdateProspects`), which has no `/batch` segment.

**One prospect: nested against top-level.** Changing or removing a prospect goes through its call list at `/dialer/call-lists/{callListId}/prospects/{prospectId}`, with PATCH for `UpdateProspect` and DELETE for `DeleteProspect`. Reading one uses `GET /dialer/prospects/{prospectId}` (`GetProspectbyID`), a path that takes no call list ID.

Scopes, the named permissions that an operation requires, also vary from one endpoint to another. According to the plugin's reference, scope names are defined per operation and are frequently granular. It advises checking the Zoom API Hub operation page for the exact scopes before implementation, which applies separately to each member of these pairs.